Mei supports the sales team, and a colleague reports that the assistant in PowerPoint failed partway through restyling a deck. She opens the tracing tool and finds records from dozens of people mixed together, with no email address to sort by. She starts guessing from time ranges.

A single filter works better. Her company runs Office agents through its own gateway, which is a direct provider deployment (as are Amazon Bedrock and Google Vertex AI), and sends telemetry to a custom OpenTelemetry collector. Filtering the spans, the individual records in a trace, by `session.id` isolates one continuous add-in session.

The `session.id` value doesn't say who the user was, because spans in this mode carry no `user.email` or `user.account_uuid`. To confirm the session is her colleague's, Mei checks `document.url` for the deck and correlates the session with the gateway access logs.